`TOOL_CATEGORIES` and `SUBAGENTS` are the two Python lists that pick an agent's pre-built components in the breakouts of Anthropic's Agent SDK workshop (`anthropics/agent-sdk-workshop`). Every breakout has a `config.py`, and the same menu of components is available in each one. `TOOL_CATEGORIES` enables groups of tools, whose definitions live in `_shared/tool_library.py`. `SUBAGENTS` enables helper agents, whose definitions live in `_shared/subagent_library.py`.

```python
# config.py
TOOL_CATEGORIES = ["knowledge", "support"]
SUBAGENTS = ["researcher", "summarizer"]
```